Before a beverage company's marketing team adds anything to Claude, an operations specialist writes up an inventory of what it includes. The team has asked for the Bluefish plugin, which brings Bluefish data into Claude to ground AI marketing decisions, and he needs the exact tool names for his record.

The plugin's page in the Claude marketplace, at claude.com/marketplace/plugins/bluefish, lists ten tools:

- `ai_citations`
- `ai_sources`
- `brand_positioning_scores`
- `brand_safety_scores`
- `explain_concepts`
- `get_brand_account_config`
- `list_accounts`
- `list_job_dates`
- `search_concepts`
- `search_responses`

The names share prefixes that make the count easy to check. Two begin with `ai_`, two with `brand_`, two with `list_` and two with `search_`, which makes eight. The remaining two are `explain_concepts` and `get_brand_account_config`. He copies all ten into the inventory under Bluefish.